Claude's approval page is the step in Sign in with Claude (beta) where a user sees what an app wants. It appears after the user chooses Claude, from a connector or a login page, and signs in. The page displays the app's name and its request: an identifier for the user's account, plus email address and name if the app requested them. Once the user approves, the browser returns to the developer's server, and the app receives a signed ID token holding those details.